**`tool_reference` blocks and async tool results (Claude Messages API)**

`tool_reference` blocks are the one exception in the `content` rules for async tools. A running result (`status: "running"`) or a late result (one sent afterward for the same call) follows the rules for any `tool_result` block, but it can't contain `tool_reference` blocks. Send those blocks in one final result as the call's first result, once the tool has finished.